**Damage that goes unnoticed for weeks**

Weeks can pass before anyone spots harm done by an integration that changes a business's system of record with no person reviewing the changes. That risk is the reason Anthropic's Small Business plugin warns against write access that lacks a confirmation step. The warning sits in the gotchas list of the plugin's build-connector skill, under the heading "a write connector with no approval gate."